`top_p`, `top_k` and `temperature` trigger errors in the Claude Messages API under two different rules, and the API version decides which rule applies. From API version `2026-10-21` onward, a request that includes any one of the three returns a 400 error, whichever model it names. Under earlier versions the risk is tied to the model: Claude 4.7 and later models, as well as Claude Mythos Preview, can return a 400 error when these parameters are present. Omitting all three avoids the error in both cases.